Attendance in the Zoom plugin's meeting dashboard example (`anthropics/knowledge-work-plugins`) is tracked with two participant statuses. A person is `'in_meeting'` once the webhook handler copies `payload.object.participant` into the meeting's `participants` array, which happens on `meeting.participant_joined`. The entry becomes `'left'` and gains a `leave_time` when the handler matches it by `user_id`, which is the response to Zoom's `meeting.participant_left` event.

```javascript
// joined
meeting.participants.push({
  ...payload.object.participant,
  status: 'in_meeting'
});

// left
const p = meeting.participants.find(
  p => p.user_id === payload.object.participant.user_id
);
if (p) {
  p.status = 'left';
  p.leave_time = payload.object.participant.leave_time;
}
```